The `add-registry` command of the Claude Cookbooks (`.claude/commands/add-registry.md` in anthropics/claude-cookbooks) gives Claude three numbered steps for adding a notebook to `registry.yaml`. First, Claude reads the notebook at the specified path to understand its content. Second, it checks that the notebook's author exists in `authors.yaml`. Third, it generates the registry entry with the required fields.